**Q: How did Travis Bryant score non-tech companies, like law firms or manufacturers, in his Claude Cowork account scoring at Anthropic?**

Those accounts fall under what Bryant, who runs US mid-market go-to-market at Anthropic, calls industries, and they had their own five-dimension rubric, separate from the one for tech accounts. He names two of its dimensions as examples. One was knowledge-worker density, which he says can be very high at law firms and lower in manufacturing because so many employees are on the shop floor. The other was public AI commitments, measured by mentions on the company's open jobs page. Claude Cowork then produced a score and a rationale for each dimension.